Priya, a freelance developer, has been asked by a small design agency to build a tool that posts chat messages in Zoom as the individual employee who is using it. She wants a guide that matches this per-person model before she writes any authorization code.

The guide she needs is the Team Chat OAuth setup example in the partner-built Zoom plugin, found in the anthropics/knowledge-work-plugins GitHub repository at `partner-built/zoom-plugin/skills/team-chat/examples/oauth-setup.md`. It covers OAuth for the Zoom Team Chat API, which performs user-level actions. That fits her case because the example obtains and stores tokens for each user. It lists the app type, redirect URL and typical scopes, describes the flow and the token exchange, and explains two common errors. Once she has a user token, the example points her to `send-message.md` for posting a message and to `token-management.md` for refresh strategy.